**Timeline: How Section Came to Build on Claude**

These stages follow Anthropic's customer case study on Section, an AI workforce transformation company. Only the 2023 events carry calendar dates.

**Founding.** Section started as a leadership training provider that aimed to build the business school of the future.

**Early 2023.** CEO Greg Shove began exploring generative AI and judged it a technological shift akin to the early internet. The company pivoted to AI upskilling, and Shove told the team that AI would be infused into every aspect of the business.

**August 2023.** Shove and COO Taylor Malmsheimer ran a spontaneous experiment ahead of a board meeting. Several AI platforms received the board materials, and each was asked to play a board member and supply likely questions and feedback. Once the meeting was over, the two checked their notes against Claude's predictions. "Claude identified 92% of the feedback the board brought up," Malmsheimer said.

**After the board experiment.** Section rolled out Claude for teams to its staff of 25. The marketing team loaded survey data and market research into Claude Projects to form a "voice of the customer" repository, and worked with Claude to sharpen the company's positioning and ideal customer profile.

**ProfAI development (undated).** The first prototype of ProfAI, Section's AI coach, was made with GPT-4. Section ultimately chose Claude, which it judged the better performer as a strategic thought partner.

**At the time of the case study.** Section was launching ProfAI and planned to upskill 100,000 employees on AI that year, followed by one million the next year.